**How to resume an inquiry when the customer answers (rfq-to-quote)**

The `rfq-to-quote` skill in Anthropic's Claude for Manufacturing plugin pauses after step 5 while the customer answers its questions. These are the instructions it gives Claude for when the answers arrive.

1. **Keep the same inquiry.** An answer revises the existing inquiry and never opens a new one. If the inquiry came from the Open work page, where paused inquiries are saved, the first line of the reply says so: "Picking up EH-RFQ-0912 from your Open work page, paused at step 5."
2. **Match answers to questions** using the numbers in the saved `open_questions`.
3. **Re-enter at step 2, not step 5.** The answer is new source material and is extracted with its own source reference. The gaps register shrinks as a result.
4. **Let step 5 re-score** the bid/no-bid recommendation on the fuller picture.
5. **If the recommendation flips, say that it did and why.** The earlier yes at Gate 2, the bid/no-bid confirmation, lapses, because it covered the recommendation shown in `bid_decision_basis` and not the new one.
6. **Reset and ask again.** Return the decision, and the changed line's, to `draft`. Set `bid_decision_reset` to what changed, then ask Gate 2 again and name the change. A line is never quoted on a yes given before it flipped.
7. **Do not treat the new Gate 2 yes as permission to price.** Hours and price wait for a separate yes at Gate 3 (step 8, where the estimator confirms the design) or for a recorded override. The turn that shows the operation list does not also price it. That yes is written to `gates_passed` with its lines and revision, and a later drawing revision is not covered by it.